**Recovering the cache-miss cost when retrying a refusal on a fallback model**

An application that retries a refused request on the fallback model in Claude's beta Messages API can have the cache-miss cost refunded. The window is 5 minutes from the refusal, after which the code that grants the refund expires. Only eligible refused models yield such a code, and for the others the field is `null`. The code arrives as `stop_details.fallback_credit_token` and goes on the retry request under the name `fallback_credit_token`.